A bike-share operator inherited a support bot configured for Claude Sonnet 4.6 and is redeploying it on Microsoft Foundry (hosted on Azure). Riders mostly ask where to dock, but some dispute a fare built from several trips. The developer wants quick replies to the first group and careful ones to the second.

Adaptive thinking fits, because Claude weighs each request's complexity and thinks only when reasoning would improve the answer. The inherited model has to change, though. Microsoft Foundry (hosted on Azure) supports adaptive thinking through the Messages API on Claude Sonnet 5.6, Claude Sonnet 5.5, Claude Sonnet 5, and Claude Haiku 5.5, and Claude Sonnet 4.6 is absent from its list. After switching to one of those four, set `thinking` to `{"type": "adaptive"}` and handle responses that arrive without a thinking block.